Kiran Hinds uses Claude Code through Amazon Bedrock and connects it to a direct HTTP tool server over MCP, the protocol for giving Claude external tools. After an update she wants to know whether the way Claude Code talks to that server changed, and how to go back if it did.

It did change in Claude Code 2.1.274. Installs on Bedrock, Vertex and Foundry, along with telemetry-disabled installs, now use the v2 MCP client and MCP 2026-07-28 negotiation with direct HTTP servers by default. Other installs already worked this way.

Kiran can opt out with either of two environment variables:

```bash
export MCP_SDK_GENERATION=v1
```

or

```bash
export MCP_PROTOCOL_NEGOTIATION=legacy
```